A report that only filters by project or project tag, for example with `claude_project_ids[]`, is free of the range and tag-count limits on project grouping in Claude Platform's Usage and Cost Analytics API. Once `group_by[]` includes a project or project tag, the limits apply and a violation yields a `400` error. Which limits apply turns on the rest of the grouping: adding `cost_type` or `token_type` changes nothing, while any dimension other than those two, `claude_project_id` and project tags is "another dimension". The feature is in beta (`analytics-usage-cost-2026-08-24`).